**Q: I've shipped a Zoom Meeting SDK app on Windows where the SDK draws the main view, and now I need one pop-out window. What are my options short of rewriting all the rendering?**

Use the Hybrid approach. According to the Zoom plugin's Meeting SDK (Windows) skill, Hybrid fits when you want the easy SDK rendering for the main meeting view but also need raw frames for specific purposes, such as recording or one pop-out window.

Hybrid combines the two other approaches in one application. Initialize with `ENABLE_CUSTOMIZED_UI_FLAG` and keep `ICustomizedVideoContainer` for the main view, where the SDK renders and you handle layout. Then call `createRenderer()` and `subscribe()` to get raw frames through `IZoomSDKRenderer` for the specific users you care about. The skill states that both can run simultaneously.